`anthropic.Anthropic()` creates the Python SDK client used to stream a Claude answer with web search enabled. The client's `messages.stream()` method is opened in a `with` statement, receives the web search tool in `tools`, and exposes the reply text through `stream.text_stream`:

```python
import anthropic

client = anthropic.Anthropic()

with client.messages.stream(
    model="claude-opus-5-6",
    max_tokens=1024,
    tools=[{"type": "web_search_20250305", "name": "web_search", "max_uses": 5}],
    messages=[
        {"role": "user", "content": "What is the weather like in New York City today?"}
    ],
) as stream:
    for text in stream.text_stream:
        print(text, end="", flush=True)
```

The request goes to Claude Opus 5.6, and the loop prints each piece of text as it arrives.